A Terraform plan for a new Claude Tag resource may warn that settings will be cleared without telling you what they currently hold. Take the warning seriously, because cleared values can't be recovered. On its first apply, `anthropic_beta_claude_tag_slack_workspace` always clears omitted settings among `enabled`, `instructions`, `model`, `environment_id`, and `guest_policy`; `anthropic_beta_claude_tag_slack_channel` does the same when the channel was set up earlier. With this beta API (Claude Enterprise organizations only), the way to view and preserve those values is to import the channel or workspace first.